**How do I make `claude --cloud` upload my local repo?**

Set the environment variable `CCR_FORCE_BUNDLE` to `1`. Claude Code then forces `claude --cloud` to bundle your local repository and upload it. On macOS, Linux or WSL:

```bash
export CCR_FORCE_BUNDLE="1"
claude --cloud
```

The variable requires feature-flag fetching. Some Claude Code environment variables turn that fetching off, so if the bundle isn't being forced, check whether one of them is set in your shell or in a settings file. A shell export lasts for that terminal session only, while an entry under `env` in `settings.json` applies every time `claude` runs.